`id` and `find_one_by.slack_workspace_id` take different identifiers in the Anthropic Terraform provider's `anthropic_beta_claude_tag_slack_workspace` data source. `id` is the workspace's identifier and starts with `slws_`. `find_one_by.slack_workspace_id` is Slack's identifier for one workspace, matching the workspace object's `slack.workspace_id` and not its `id`. When it is given, `data` holds that workspace alone, or nothing when the workspace is not set up.

```hcl
data "anthropic_beta_claude_tag_slack_workspace" "by_id" {
  id = var.workspace_id # starts with slws_
}
```